**Side by side: request one and request two of a Messages API tool call**

Comparing the two request bodies behind one tool call on the Claude Messages API shows what stays fixed and what is added. The values are from a `get_weather` exchange with `claude-opus-5-6`.

| Field | First request | Second request |
|---|---|---|
| `model` | `claude-opus-5-6` | `claude-opus-5-6` |
| `max_tokens` | 4096 | 4096 |
| `tools` | `get_weather` definition | the same definition, sent again |
| `messages` | one entry | three entries |
| `input_tokens` in the response's `usage` | 610 | 720 |
| `output_tokens` in the response's `usage` | 74 | 41 |

Among the request fields, only `messages` differs. The second body repeats the first in full, including the tool definition, and then extends the conversation. The user's question keeps first place. An `assistant` message follows, holding the `content` of the first response. The last entry delivers the tool's output:

```json
{
  "role": "user",
  "content": [
    {
      "type": "tool_result",
      "tool_use_id": "toolu_01T1x1fJ34qAmk2tNTrN7Up6",
      "content": "Morning fog, then sun. High of 64°F, wind 15 mph."
    }
  ]
}
```

Although a tool produced this text, the role is `user`. The block has a `type` of `tool_result`, a `tool_use_id` and `content`, and here `content` is an ordinary string.

The usage rows follow from the longer body. Input grows because the second request is billed for four things: the tool, the question, the call and the result.